**What does `retries_exhausted` mean?**

*My Managed Agents session went idle with `retries_exhausted`. Going by the name, it retried until it gave up, and everything is dead now. Right?*

Both parts need adjusting. In Claude Managed Agents (beta), this stop reason on a `session.status_idle` event says that the agent's turn failed on an error. That covers two situations: the retries ran out, or the error is one that can't be retried at all. A billing failure is an example of the second kind.

The stop reason also describes the agent's turn only. A workflow run, which is the server's background execution of a program the agent wrote, might still be running when this idle arrives. Look for that run's `workflow_run.status_ended` event to learn whether it has finished.